An administrator at a school-bus routing company has just been handed a Console Admin API key. Before lunch she wants to see one day of her team's coding-assistant activity in a terminal, with no project setup.

One cURL command against the Claude Code Analytics API, available on the Claude API, is enough:

```bash
curl "https://api.anthropic.com/v1/organizations/usage_report/claude_code?starting_at=2025-09-08&limit=20" \
  -H "anthropic-version: 2026-10-21" \
  -H "x-api-key: $ANTHROPIC_ADMIN_KEY"
```

The required `starting_at` parameter picks the day as a UTC date in YYYY-MM-DD format. The optional `limit` sets records per page; 20 is the default and 1000 the maximum. The `anthropic-version` header carries `2026-10-21`, and `x-api-key` carries her Admin key from the `ANTHROPIC_ADMIN_KEY` environment variable. A key scoped to a single workspace would not work in its place.